Priya is taking over a multiplayer training simulator built in Unity, and her first job is to write the configuration checklist for its video feature. She needs to know which settings must exist up front and which get filled in while the app runs.

The Zoom Plugin, a partner-built Claude plugin in the GitHub repository anthropics/knowledge-work-plugins, answers this in its Video SDK Unity reference. Its table lists five environment variables. Three are marked required:

- `ZOOM_VIDEO_SDK_KEY`
- `ZOOM_VIDEO_SDK_SECRET` (server only)
- `VIDEO_SDK_TOKEN_ENDPOINT`

Two are marked as runtime values:

- `VIDEO_SDK_SESSION_NAME`
- `VIDEO_SDK_USER_NAME`

The origins of the values explain the split. The key and secret come from Zoom Marketplace, and the endpoint comes from the backend deployment config. The session name and user name come from the game or app itself. Priya puts the first three on her setup checklist.